A bakery chain's inventory agent only has to crunch an uploaded sales spreadsheet. To keep it from browsing, the developer wrote "please don't look things up online" in its instructions, and he would prefer an actual switch.

The built-in toolset of Claude Managed Agents has two web tools, `web_fetch` and `web_search`, and each has its own config. In the Java SDK, where Managed Agents is under the `beta()` namespace, one `addConfig` call per tool on `BetaManagedAgentsAgentToolset20260401Params.builder()` turns it off:

```java
var toolset = BetaManagedAgentsAgentToolset20260401Params.builder()
    .addConfig(BetaManagedAgentsWebFetchToolConfigParams.builder().enabled(false).build())
    .addConfig(BetaManagedAgentsWebSearchToolConfigParams.builder().enabled(false).build())
    .build();
```

The result is passed to `.addTool(toolset)` on `AgentCreateParams.builder()`. `enabled` should be true only when the job as described needs the web, and a general-purpose or open-ended job keeps both tools off.